**How web page fetches are restricted in Claude for Government**

When Claude fetches a web page in a Chat conversation or a Cowork task in Claude Desktop on Claude for Government, the destination is tested against the agency's egress allowlist before any request goes out. A redirect doesn't skip the test, because it is repeated at every hop. Reviewers should note that the comparison uses the host's name and ignores the address that name resolves to. The allowlist entries are found under **Allowed network hosts** on the Config page.